**Requirements revealed piece by piece cost tokens in coding sessions**

A user opens with a vague request, mentions a constraint two messages later, and explains the real goal after that. With Claude Sonnet 5, this progressive pattern of ambiguous or underspecified prompts tends to lower token efficiency, and it sometimes lowers performance too. The alternative is upfront specification: putting the task, intent, and constraints into the opening human message, clearly and accurately. Doing so can help Claude Sonnet 5 act with more autonomy and intelligence in a coding product and keep post-turn token usage small.